**Troubleshooting: access to Enterprise Frontier Safeguards with a BAA, ZDR or PHI**

Enterprise Frontier Safeguards (EFS) stores safety data from Claude requests in a bucket that your company or your customer holds. Offering it to customers is in beta. These entries cover the agreements that change your route.

**We have a Business Associate Agreement (BAA). Does accepting the terms let an organization that processes protected health information (PHI) use EFS?**
No. On Claude Platform, accepting the terms opens EFS only to organizations that process no PHI, and a BAA with Anthropic makes no exception.

**We have a BAA and run Claude on Amazon Bedrock or Claude Models on Google Cloud (Google managed).**
With a BAA, EFS isn't currently available on either of those two platforms.

**We have both a BAA and Legacy Zero Data Retention (ZDR).**
Use EFS in a new organization. Do not confirm that your existing organization is free of PHI. That applies to both channels: the Verification Portal and your account team.

**We accepted the ZDR terms but never the EFS terms.**
The setup for offering EFS to customers isn't your route. Follow the User profiles guide.

**We only want EFS for our own staff's use of Claude.**
Get EFS for your internal organization instead of following the steps meant for serving customers.

**We don't know whether we may offer EFS at all.**
Anthropic's approval is required. Ask your account team, or the Anthropic sales team if no account team is assigned to you.